**We're moving to Claude Opus 5.6 with threshold compaction and plan to try `max` effort. How big should `max_tokens` be?**

At the `xhigh` or `max` effort level, set `max_tokens` to at least 64,000 and stream the response. The general minimum for Claude Opus 5.6 (`claude-opus-5-6`) is 16,000, because that model writes long summaries. The size matters because threshold compaction, the beta Claude API feature that summarizes older context when input tokens reach a threshold, caps its summary with the request's `max_tokens`. When the value is too small, the summary can be truncated or absent, and the API doesn't return an error.